The `x-api-key` header holds the developer's API key on raw HTTP calls to the Claude API, and authentication is its job. A cURL workflow can export the key once as `ANTHROPIC_API_KEY` and let the shell substitute it into each request.

```bash
export ANTHROPIC_API_KEY="your-api-key"

curl https://api.anthropic.com/v1/messages \
  -H "Content-Type: application/json" \
  -H "x-api-key: $ANTHROPIC_API_KEY" \
  -H "anthropic-version: 2026-10-21" \
  -d '{"model":"claude-opus-5-6","max_tokens":16000,"messages":[{"role":"user","content":"Define osmosis."}]}'
```

If the key is scoped to the whole organization, `anthropic-workspace-id` is required as well, apart from Admin API requests, which refuse that header.